An engineer at a fitness-app startup is retiring the old install of an MCP tunnel in Claude Enterprise after switching certificate setups. Her cleanup checklist says to delete the old install and always revoke its certificate authority (CA). However, another team's install of the same tunnel uses that CA.

The checklist needs two corrections for a certificate option change. First, the old install is removed using its own name and directory, not those of the second install that replaces it. Second, an Owner (Owner or Primary Owner) revokes the old install's CA only if nothing else uses it. Revoking a CA in use makes requests fail, so here the CA stays active for the other team. Both rules hold whether the first install is removed early, before the second is set up, or at the end.